The treasurer of a community theater, Hal, builds next season's budget with two board members. He asks Claude for numbers, types them into his own file, and recalculates totals by hand whenever someone changes the ticket price.

What Hal needs is Claude Sheets, one of the named kinds of artifacts in Claude. Claude Sheets is best for a spreadsheet with formulas that a person, their teammates and Claude edit together, like a budget or a forecast. Hal, both board members and Claude can all edit the same budget, with formulas for the totals.

Claude Sheets is in beta and is for paid plans. On such a plan, Hal can write in a conversation, "Set up next season's budget in Claude Sheets," or he can describe the budget work and let Claude choose the kind of artifact that fits.